A university library already lets Claude search its catalog through a Claude Platform MCP tunnel (research preview) installed with the Anthropic Helm chart. A second internal server, for room bookings, now needs exposing, and the developer wants to change nothing except the configuration.

Routine changes such as routes, replica count or NetworkPolicy go through `helm upgrade`. She adds the new entry under `gateway.config.routes` in `values.yaml` and runs:

```bash
helm upgrade mcp-tunnel \
  oci://us-docker.pkg.dev/anthropic-public-registry/charts/mcp-tunnel \
  --version 2.1.0 \
  -n mcp-tunnel \
  -f values.yaml
```

The `--version` flag should be on every `helm upgrade` of this chart. Without it, Helm may pull a newer chart unexpectedly, and a small route edit would become a chart upgrade as well. Pinning `2.1.0` keeps the library on the version it names.